**The `anthropic-version` header on Create RBAC Group**

`anthropic-version` is a request header accepted by the Claude API's Create RBAC Group endpoint, `POST /v1/organizations/rbac_groups`. Its type is string and it is optional on this endpoint. The endpoint creates an RBAC Group in a Claude Enterprise tenant and is open to Claude Enterprise organizations only. In a curl command the header is passed like this:

```bash
-H 'anthropic-version: 2026-10-21'
```